**Example `GetPromptResult` for a code review prompt**

The `GetPromptResult` below is what a Model Context Protocol (MCP) server on version 2026-07-28 can return for a `prompts/get` request. Its `resultType` is `"complete"` and its optional `description` reads "Code review prompt". The `messages` array contains a single `PromptMessage` with the role `user`, whose content is a `text` block asking for a review of a short Python function.

```json
{
  "resultType": "complete",
  "description": "Code review prompt",
  "messages": [
    {
      "role": "user",
      "content": {
        "type": "text",
        "text": "Please review this Python code:\ndef hello():\n    print('world')"
      }
    }
  ]
}
```